Someone who wants to see Claude Cowork tasks carried out from beginning to end, without preparing anything first, can watch an Anthropic webinar built for that purpose. It takes one hour, is available on demand, and asks for no prerequisites and no setup. Its presenters work through a few tasks in full, and Anthropic says viewers will finish the hour knowing how to run their first real task and where to go next. The session is titled "Claude Cowork in an Hour: Where do I start?"